A surface grant in Claude Enterprise should follow what a group needs and will use, not what the contract happens to cover. Surfaces are the places members use Claude, and a contract can include several, for example Claude chat, Claude Cowork, Claude Code and Claude for Microsoft 365. Under most Claude Enterprise contracts, every covered surface is available for the organization to switch on, but that availability alone is not a reason to grant a surface to a group.